One database has to be the target of the main, control, and listen connection strings when self-hosted Claude Managed Agents is upgraded from 0.17.0 or an earlier release. A mismatch among them leads to a failed migration or a failed server. Compare any `store.control_database_url` or `store.listen_database_url` value that you configured with `store.database_url`, and correct whichever of the two reaches somewhere else.